Simple compaction on the Claude API means sending a summary plus the new turn and nothing older. It is one of the choices for a harness whose truncation of old turns breaks preserved thinking, the check that context before replayed `thinking` blocks is unchanged. Server-side compaction or context editing is another. The third keeps the window and either strips the retained turns' thinking as a deterministic, recorded strip or sends `drop_block`. Those last two are equivalent in effect, and their impact should be measured.